**Q: Can I switch off the skills that ship with Claude Code, like the deep research one, on a company machine running Claude Desktop?**

On a third-party (3P) deployment, yes. Claude Desktop v1.15962.0 (2026-06-25) added a managed config key named `disableBundledSkills`. A managed config key is a setting that an administrator provisions for the app. This key turned off Claude Code's bundled skills and workflows, and `deep-research` was the example that the release gave. It covered bundled workflows as well as bundled skills, despite the word "Skills" in its name. Its scope was the device: the bundled skills and workflows were turned off on that device.